**CMEK feature lists and the Anthropic account team**

Customer-managed encryption keys (CMEK) come with two lists of features that they turn off, one for Claude Platform and a separate one for Claude Enterprise. Consult the list for your product when a feature has stopped working, since it might be among those turned off. For a CMEK problem that fits none of the documented causes, the contact is your Anthropic account team.